An administrator for a car-rental company plans to shorten the list of processing locations that the workspace permits. The developer of the roadside-questions assistant asks whether agents configured under the old list get to keep their setting.

They don't. In Claude Managed Agents (beta), an agent's `inference_geo` pin (`"us"` or `"global"`, set in the `model` object) is checked against the workspace's `allowed_inference_geos` list at three points: when the pin is set, when a session is created from the agent, and on each turn of that session. Once the list stops allowing the pin, no new sessions can be created from the agent, and sessions in progress refuse further turns. A pin that was valid when it was set gets no exemption, since workspaces rely on these checks for compliance and data residency.

Before the list changes, the developer should update the agent's `model` object to change or clear the pin.